**Block types in one Programmatic Tool Calling response**

A Programmatic Tool Calling (PTC) response from the Claude API, where Claude writes code that calls tools in the Code Execution environment, can mix several block types in one message. The November 2025 Claude Cookbook example, written in Python for `claude-sonnet-4-6`, included a message with six blocks. Block 1 was a Code Execution Result holding the output of the previous script. Block 2 was text. Block 3 was a Server Tool Use block containing new code. Blocks 4 to 6 were Tool Use blocks, each a `get_custom_budget` call made by that new code.